**60 messages per second, about 1KB, best effort**

Sixty messages per second is the ceiling on send rate, roughly 1KB is the recommended upper bound on message size, and delivery is best effort with no guarantee. These figures describe the command channel, the Zoom Video SDK's mechanism for exchanging custom data among participants. They come from the limitations table on the "Command Channel" Windows example page of the Zoom plugin, published in Anthropic's knowledge-work-plugins GitHub repository.